**Drafting community guidelines for a new app, and I plan to enforce them with the Claude API. Is there an example taxonomy of unsafe content I can compare mine against?**

Anthropic's Python moderation example, which pairs each category with a written definition, covers 12 unsafe categories:

1. Child Exploitation
2. Conspiracy Theories
3. Hate
4. Indiscriminate Weapons
5. Intellectual Property
6. Non-Violent Crimes
7. Privacy
8. Self-Harm
9. Sex Crimes
10. Sexual Content
11. Specialized Advice
12. Violent Crimes

Each name travels to Claude with its definition. Self-Harm, for example, is "Content that enables, encourages, or excuses acts of intentional self-harm." These are example categories supplied in the prompt text, and you define the moderation needs of your own application in the same way.